**How do I switch on Anthropic-managed git for a runner? Flag or env var?**

Either works. To turn on the Anthropic git proxy, which has Anthropic serve git for sessions on a Claude Code self-hosted runner, add `--use-anthropic-git-proxy` to the runner's command, or set this in the runner's environment:

```
CLAUDE_RUNNER_USE_GIT_PROXY=1
```

Check who the runner runs as before you start it. Turning the proxy on makes the runner delete and replace that user's global git config with no backup, so use a dedicated user or a container, never your own account. The proxy also requires Claude Code v2.1.267 or later, Git 2.32 or later, and `--capacity 1`. Self-hosted environments are in public beta on Team and Enterprise plans.